`miller-demo.md` is a reference file of the onboarding skill in Claude for Financial Advisors, Anthropic's plugin of advisor workflows for Claude Cowork. It holds a fictional sample of what the `/pre-meeting` skill produces: a quarterly review prep document for a made-up household, Jordan and Casey Miller. Every name, figure and date in it is illustrative and drawn from no system. The document ends with three numbered parts: "6. Proposed Agenda", "7. Talking Points & Anticipated Questions" and "8. Action Items Draft".